# Design note: state for background work in a Python async tool loop

**Context.** Async tools on Claude Platform, for models that support them, let slow tools run in the background. Our loop calls the Messages API directly. Besides running the slow tool, it answers Claude's calls to the `wait` tool, delivers late results (final results sent after background work finishes), and ends any call that it stops. Following Anthropic's example program, four module-level objects support those duties:

```python
import threading
from concurrent import futures

executor = futures.ThreadPoolExecutor()
running: dict[str, futures.Future[str]] = {}
packages: dict[str, str] = {}
stop = threading.Event()
```

**Starting and tracking.** Work begins with `executor.submit`, and the returned future goes into `running` under the call's `tool_use_id`. The `packages` dict uses the same key to hold the package name. A call that fails or gets stopped can then be described by name in its result.

**Waiting and collecting.** One line blocks until the first running call completes or `seconds` elapse:

```python
futures.wait(running.values(), timeout=seconds, return_when=futures.FIRST_COMPLETED)
```

Afterward the collector goes through all of `running`, deletes every future that is done, and produces a final `tool_result` block for each of them. Unfinished futures stay for the next pass.

**Stopping.** All workers share one `threading.Event`. The stand-in for the slow tool spends its 10 seconds waiting on that event, so it can be interrupted:

```python
def run_tests(package: str) -> str:
    if stop.wait(timeout=10):
        raise RuntimeError("The test run was stopped.")
    return f"{package}: 227 passed, 1 failed (test_login)"
```

If the event is set, the function raises `RuntimeError("The test run was stopped.")`. Otherwise the timeout passes and it returns the fixed summary. Because the event is shared, setting it once reaches every test run that is waiting on it.